# Three tool results, before and after (Claude Messages API)

A materials lab gives Claude a `run_simulation` tool and a `cancel_simulation` tool that takes a job ID. With async tools, which need no beta header of their own, the application answers a slow call with `status: "running"` and sends the outcome later as a late result. These rewrites fix three blocks from its first draft.

**1. A first result that sounds finished**

```json
{ "type": "tool_result", "tool_use_id": "toolu_11", "status": "running",
  "content": "Mesh built. Peak stress 412 MPa at node 88. Solver log follows: ..." }
```

These numbers read like an outcome, which can lead Claude to treat the call as finished. The solver log is also text that the application doesn't control, so it stays out of a first running result. The rewrite is brief and saves the output for late results:

```json
{ "type": "tool_result", "tool_use_id": "toolu_11", "status": "running",
  "content": "Simulation sim-204 is still running." }
```

**2. A missing identifier**

`"content": "Still working."` gives Claude nothing to pass to `cancel_simulation`. Naming `sim-204` supplies the ID that the tool accepts. If several simulations overlap, put the ID in every late result too, which can help Claude match output to its call.

**3. An error marked twice**

```json
{ "type": "tool_result", "tool_use_id": "toolu_12", "status": "failed", "is_error": true, "content": "" }
```

`status` and `is_error` can't share a block, and `is_error: false` is no exception. A `failed` result also needs text that isn't empty:

```json
{ "type": "tool_result", "tool_use_id": "toolu_12", "status": "failed",
  "content": "The geometry file has no boundary conditions." }
```

Any tool that the application runs can open with `failed` or `completed`, and such a call doesn't need the wait tool. The rewritten blocks don't work in batch processing, where a `tool_result` block can't have `status` at all.